# Configuration review: a Microsoft 365 card that misses its goals

An administrator setting up the Microsoft 365 connector for Claude Desktop in Claude for Government wants Claude to forward mail, start Teams chats, post in channels, share files by link and update a SharePoint list. The proposed **Microsoft 365** card on the Config page has the default read permissions plus these selections:

```
Access (write):  Mail.Send, ChatMessage.Send, Files.ReadWrite.All
Optional tools:  none
```

**Forwarding: correct.** `Mail.Send` lets Claude send mail, send drafts and forward mail for the member. The pre-send checks for forwards and drafts use a mail read permission (`Mail.Read`, `Mail.Read.Shared` or `Mail.ReadWrite`), and the first two are defaults.

**Teams: incomplete.** `ChatMessage.Send` reaches only the member's existing chats. New chats need `Chat.Create`, and channel posts need `ChannelMessage.Send`.

**Sharing links: incomplete.** `Files.ReadWrite.All` includes sharing links for people in the agency's Microsoft tenant, but **Sharing links** must also be selected under **Optional tools**. The reviewer notes the permission's breadth: Claude can also create, replace, rename, move, copy and delete OneDrive and SharePoint files and folders that the member can edit, and, with the matching optional tool, publish SharePoint pages.

**List updates: missing.** Adding, editing and deleting list items takes `Sites.ReadWrite.All` plus **SharePoint lists and page publishing**.

The corrected card:

```
Access (write):  Mail.Send, ChatMessage.Send, Chat.Create,
                 ChannelMessage.Send, Files.ReadWrite.All,
                 Sites.ReadWrite.All
Optional tools:  Sharing links, SharePoint lists and page publishing
```

The optional tools need Claude Desktop 19.9903.0 or later, and each permission must be added and approved on the Entra app registration.